**I just installed the `ant` CLI and logged in. How do I send Claude a first message, and will I get back only the reply text?**

Call the Messages API with `ant messages create`, giving a model, a token limit, and a message:

```bash
ant messages create \
  --model claude-opus-5-6 \
  --max-tokens 1024 \
  --message '{role: user, content: "Hello, Claude"}'
```

You get more than the text. The output is the full Claude API object, including `model`, `id`, `type`, `role`, `content`, `stop_reason`, and `usage`. The reply itself sits in the `content` array as a block with `"type": "text"`, and `usage` reports `input_tokens` and `output_tokens`. To pull out a single field, use the CLI's built-in `--transform` query.